**Pre-trained scvi-tools models on HuggingFace**

scvi-tools maintains pre-trained models on HuggingFace at huggingface.co/scvi-tools, according to the label transfer reference of the scvi-tools skill in Anthropic's bio-research plugin. A model file can be fetched with `hf_hub_download` from `huggingface_hub` and loaded as a scANVI model together with the query data `adata_query`. The repository name below is the document's example. The document adds that many published atlases provide pre-trained models, which load the same way.

```python
from huggingface_hub import hf_hub_download

model_path = hf_hub_download(
    repo_id="scvi-tools/example-model",
    filename="model.pt"
)

model = scvi.model.SCANVI.load(model_path, adata=adata_query)
```